A backend developer has added a home-made pattern check to her pipeline. It drops any file id that doesn't resemble the sample `claude_gen_file_abc123`, and she wonders whether the check should be stricter.

She should remove it. In the Claude Compliance API, the id of a file that the assistant created via tool use, `claude_gen_file_id`, is meant to be treated as an opaque string: a value to store and pass along unchanged, with no parsing of its parts. The sample is only an example.

Filtering isn't needed either. Every id that `GET /v1/compliance/apps/chats/{claude_chat_id}/messages` lists in `chat_messages[].generated_files[].id` is accepted by the metadata endpoint, `GET /v1/compliance/apps/chats/generated-files/{claude_gen_file_id}`. Her pipeline can copy each listed id straight into the path.